Summaries is a three-operation tag in the Zoom Meetings API that covers meeting and webinar summaries. `GET /meetings/meeting_summaries` lists an account's meeting or webinar summaries. The path `/meetings/{meetingId}/meeting_summary` addresses a single summary, where GET gets it and DELETE deletes it. The Meetings reference of the Zoom plugin for Claude, in the GitHub repository anthropics/knowledge-work-plugins, gives these operation IDs.

```text
GET    /meetings/meeting_summaries            Listmeetingsummaries
GET    /meetings/{meetingId}/meeting_summary  Getameetingsummary
DELETE /meetings/{meetingId}/meeting_summary  Deletemeetingorwebinarsummary
```